Developers who want to ask plain-language questions about session replays, metrics, issues or user behavior while working in Claude Code need a link between Claude Code and the service that holds that data. For data kept in LogRocket, the Claude plugin marketplace lists a plugin that supplies this connection and accepts natural language queries. Its name is simply LogRocket.